**Q: My agent ran `mcpdo connect`, got exit code 0 and `pendingAuth: true`. Should it just retry the connect?**

No, don't reconnect to fix a pending sign-in. `mcpdo`, the MCP Inspector's experimental connection client, behaves this way when a browser sign-in is needed, neither stdin nor stderr is a TTY, and `MCP_AUTO_OPEN_ENABLED` is not forced on. `connect` then exits `0` immediately with `pendingAuth: true` and an `authUrl`.

Have the agent relay that `authUrl` to whoever will sign in. Once they do, the next real command against the connection finishes it. Between the sign-in and that command, `mcpdo connections/list` reports `pendingAuthSignedIn`.